The agent object in Claude Managed Agents is a persisted, versioned configuration. A developer creates it one time and afterward refers to it by ID whenever a session starts, a session being a stateful interaction with that agent. Because sessions point at an existing agent, the agent comes first in every Managed Agents flow, beginning with `POST /v1/agents`. Without an agent there is no way to open a session.